An internal support console lists past agent runs a screenful at a time. To make its Back button work, the developer keeps a stack of every cursor seen so far and pops one when a reviewer wants the earlier screen. The runs are Claude Managed Agents sessions, fetched with `GET /v1/sessions`.

That stack can go, because the endpoint has supported backward pagination since June 30, 2026. The list response returns a `prev_page` cursor alongside `next_page`. A cursor is a value that the API hands back to mark a position in the results, and `prev_page` marks the page before the current one.

To step back, the console sends the `prev_page` value as the `page` parameter:

```
GET /v1/sessions?page={prev_page}
```

Here `{prev_page}` stands for the cursor from the most recent response. The Back button reads it from there with no saved history.